`capabilities.thinking.types` is a field that the Models API on Claude Platform returns for a model. It shows which thinking type values that model accepts. Reading it is a useful check when debugging thinking, Claude's reasoning before an answer, for example after the Claude API responds with `adaptive thinking is not supported on this model`.